**The hourly scheduled job**

The scheduled job in the monitoring example of Claude Academy's AI-native SDLC playbook runs the detection script each hour. The script prints JSON that names a tier, such as:

```json
{"tier": "3sigma", "rule": "reading above 3 sigma", "reading": 1.9, "mean": 0.2, "sigma": 0.02}
```

The job looks up the printed tier in `bands.yaml`, the response-tier config, and starts Claude with that tier's tools or routes. `3sigma` maps to the `propose` action, whose allowlist holds `gh pr create` and the one command that triggers the pre-approved runbook.